A property-management software company has lost a customer, and an engineer is cleaning up what was set up for them on Claude Platform. One item is the customer's user profile, the `uprof_` record that marked their API traffic as theirs. Months earlier, a colleague tied that profile to a workspace by setting `user_profile_id` on it.

That attachment dictates the order of cleanup. A user profile attached to a workspace can be deleted only after the workspace is archived. Archiving is one-way: an archived workspace can't be brought back. The engineer should therefore confirm that nothing still depends on the workspace, archive it, and then delete the user profile. If the customer might return and the team would want the same workspace again, the permanence of archiving is a reason to wait before deleting.